**Q: My CRM notes have one client saying she's "moderate" and another saying "keep equity under 70%". I'm curious whether the Claude for Financial Advisors rebalance review handles those two the same way.**

They are handled differently. Anthropic's portfolio-rebalance-review skill regards any captured risk tolerance as weaker than a policy document, so Claude quotes it as stated, with its date. Its form then decides its use. A tolerance carrying numbers, such as "keep equity under 70%" or "no more than a 15% drawdown", is a usable reference, and a figure can be framed as within or outside it. A single word like "moderate" or "conservative" supplies no band to fall within. Claude quotes that word beside the figure as context and computes no verdict from it; you read the two together and make the call.